`permission_policy` is the permission policy for tool execution on the `bash`, `edit` and `glob` tools in the Anthropic Terraform provider's `anthropic_beta_agent` data source, which reads a Managed Agents agent. An example path is `tools.agent_toolset_20260401.configs.bash.permission_policy`. For each of these tools the policy has three read-only nested options: `always_allow`, `always_ask` and `auto`.